**Pointing the Claude cache at the system prompt specifically**

An assistant built on the Claude API keeps its reference material in the system prompt, and the developer wants the cache marker on that material. The way to do it is to write the prompt as a dictionary with `type` and `text`, add a marker as another key in the same dictionary, and pass the dictionary to `system` inside a list. The marker is `cache_control`, and placing it on a block is manual cache control.

```python
import anthropic

client = anthropic.Anthropic()

system_blocks = [{
    "type": "text",
    "text": "You are an expert on this large document...",
    "cache_control": {"type": "ephemeral"},
}]

response = client.messages.create(
    model="claude-opus-5-6",
    max_tokens=16000,
    system=system_blocks,
    messages=[{"role": "user", "content": "What does chapter two cover?"}]
)
```